**When an answer is bland or misses the point**

An answer that wanders from the topic is repaired by stating the real goal more directly and explaining the reason behind the request. An overly generic answer needs different additions: more specific detail, examples, or a direct request for comprehensive output. Telling the AI to "go beyond the basics" is one such request. Both remedies come from the troubleshooting advice in "Best practices for prompt engineering for 2026," which Anthropic dated November 10, 2025.